**Design mismatch check in the clinical-trial-protocol skill**

Step 4 of the clinical-trial-protocol skill, from Anthropic's life-sciences repository, gets the study design from two places: Section 4 (Study Design) of the protocol, and the user's answer when prompted for sample size parameters. The prompt offers superiority or non-inferiority, with superiority as the default. If the two name different designs, Claude is instructed to tell the user that they differ, so the user can correct whichever one is wrong. Leaving the superiority default in place counts as giving an answer.